**What does `thinking-binding-controls-2026-08-01` actually turn on?**

With Claude Fable 5.2, that beta header does two things.

First, it lets you set `prefix_mismatch_behavior` to `"drop_block"`. By default, a request gets a 400 error if it returns a `thinking` block after the `system` prompt, `tools` or messages before it changed. `"drop_block"` discards the affected blocks and carries on without that reasoning. It is a stopgap while you fix the edit, as dropped blocks can raise output tokens.

Second, it makes model-switch drops visible. When a conversation leaves Claude Fable 5.2 for a model that can't read its thinking blocks, the API drops them, and `input_transformations` lists each one with `reason: "model_binding_mismatch"`.